With the application submitted, a platform team at an airport parking operator plans to reassign everyone until Anthropic replies. The team supports a vendor's Claude-based incident-logging tool and wants the safeguards program switched on the day approval arrives.

That goal calls for work during the wait. A company that plans to use Enterprise Frontier Safeguards (EFS), which is in beta, through a vendor should prepare for the EFS program requirements while its application is in review, because they can take time to meet. They come due at setup: turning on EFS in the Verification Portal, Anthropic's site for program applications, includes confirming the program requirements and accepting the terms. A team that starts only after approval reaches that step unprepared. The review can take several weeks, so the team keeps someone assigned to the requirements. Requests get EFS only if the vendor supports it.